**Letting Claude work directly with your systems**

Claude is more powerful when it can work in a team's own systems, such as a wiki or a code host. Permissions and access stay under the user's control. The mechanism that gives Claude this reach is the connector, and the rule is one per tool: someone in Claude Cowork who wants Claude to use both GitHub and Notion adds a connector for GitHub and another for Notion.